A spreadsheet at a language-exchange meetup site records every icebreaker that Claude writes. Its keeper wants extra columns for which model answered, how the reply ended and how large the exchange was, and has been filling them in by guesswork.

Those details arrive in the Messages API response of the Claude API. Beside `content`, which holds the reply, the JSON object carries `model`, `id`, `stop_reason`, `stop_sequence`, `stop_details` and `usage`. In the quickstart's sample for `claude-opus-5-6`, those fields read:

```json
{
  "model": "claude-opus-5-6",
  "id": "msg_013mHbppMPd2PrVJzGMZPt2D",
  "stop_reason": "end_turn",
  "stop_sequence": null,
  "stop_details": null,
  "usage": {"input_tokens": 21, "output_tokens": 305}
}
```

She fills the model column from `model`, the ending column from `stop_reason`, and two size columns from `usage.input_tokens` and `usage.output_tokens`. The `id` gets a column too. Her import script has to accept `null`, because `stop_sequence` and `stop_details` both hold that value in the sample.